**Testing where a new hire will land**

A tenant administrator in Claude for Government is preparing for an inspector who starts on Monday. He has set up provisioning rules and wants to check how they treat the inspector's address before anyone tries to sign in.

He uses **Preview routing** on the tenant portal's **Identity and access** page. Release 2026.12.11.1 added a warning there that appears when an address has no active synced user for provisioning rules to match.

If the warning shows for the inspector's address, it tells him something specific: the rules have no active synced user to match for that address. Rather than rewriting the rules first, he can check whether the inspector has been synced and is active, and whether he typed the address correctly, then run **Preview routing** again.